Users of Kofi's content app often change their minds halfway through a job. They see a draft image, dislike it and ask for a different direction, but his fixed pipeline built on the Claude API marches on to the next step regardless.

Kofi has built a rigid workflow, a predefined sequence of steps, and adapting to feedback is difficult to achieve that way. An agent handles it better. In an agent, Claude is given a goal and a set of tools and works out how to combine them, so it can adapt its approach based on user feedback and preferences. It might offer a sample image, ask if it works, and continue once the user approves.

This flexibility makes agents powerful for dynamic, user-responsive applications like Kofi's. It also brings trade-offs in reliability and cost that he should weigh.